Tasks is an extension to the Model Context Protocol (MCP), listed in specification version 2026-07-28, that provides asynchronous execution of long-running operations. It includes polling, mid-flight input and durable handles. Like every MCP extension, Tasks is opt-in and requires explicit support from both client and server, which clients declare through capabilities on each request and servers declare in their `server/discover` result.